A bakery-software startup scales home recipes to commercial batch sizes with Claude, from a Go backend. Today it makes one call to `claude-sonnet-5-6` and then a separate, hand-wired call to `claude-opus-5-6` for advice. The team would prefer to describe both models in a single request.

The advisor tool (beta) on the Claude API allows that. A complete call in the Go SDK reads:

```go
response, err := client.Beta.Messages.New(ctx, anthropic.BetaMessageNewParams{
    Model:     "claude-sonnet-5-6",
    MaxTokens: 4096,
    Tools: []anthropic.BetaToolUnionParam{
        {OfAdvisorTool20260301: &anthropic.BetaAdvisorTool20260301Param{
            Model: "claude-opus-5-6",
        }},
    },
    Messages: []anthropic.BetaMessageParam{ /* ... */ },
    Betas:    []anthropic.AnthropicBeta{anthropic.AnthropicBetaAdvisorTool2026_03_01},
})
```

`Model` appears twice. The outer one is the executor, the request's top-level model, and the inner one is the advisor. The advisor must be >= the executor, and invalid pairs return 400. The tool is server-side, so the backend sends no `tool_result` for it.